Unify, the prospecting plugin in the Claude marketplace, includes two agent tools, `list_agent_runs` and `cancel_agent`, named for listing agent runs and for cancelling an agent. Its tool list also contains `answer_question` and `get_me`. These four sit alongside the plugin's tools for objects, records, sequences and tasks.

```
list_agent_runs
cancel_agent
answer_question
get_me
```